**What people delegate to Claude Cowork**

Claude Cowork is the Claude product built around delegation. A user hands Claude a task, and Claude works across that person's files, calendar, email, messaging app, the web and any other tools they have connected until the job is done.

AI agents made their name writing code, yet Anthropic found a different pattern when it looked at how people use Cowork. In its announcement of July 7, 2026, it reported that more than 90% of Cowork usage was not software development. Most of it was everyday knowledge work.

Two categories were the largest, business operations and content creation, and together they made up roughly half of all usage. Anthropic gave three examples: reconciling the quarter's spend and drafting the variance memo; turning a folder of contracts into a renewals tracker with the risks flagged; and building the next day's client deck from call transcripts and pipeline data. It called this "the work around the work," meaning tasks that are rarely in anyone's job description but take up a large share of everyone's week.

The size of delegated jobs was Anthropic's stated reason for bringing Cowork to mobile and web. People keep giving Claude bigger jobs, and these do not fit in one sitting. Before the July 7, 2026 launch, Cowork lived on the user's laptop, so stepping away stopped the work.